**Authenticator apps and push approvals under CVP rules**

A code from an authenticator app does not meet the stronger sign-in standard in Anthropic's Cyber Verification Program, and neither does a push approval, an SMS, a voice call, or a code sent by email. The accepted factors are a passkey (on the device or in a password manager), a smartcard/PIV, or a FIDO2/WebAuthn security key. In line with NIST SP 800-63B-4 and CISA's fact sheet "Implementing Phishing-Resistant MFA", the program calls this standard phishing-resistant multi-factor authentication.